Two notebooks in Anthropic's claude-cookbooks repository follow one identical sample pull request as they find, prove and fix its bugs: `CMA_review_pull_requests.ipynb`, a Claude Managed Agents notebook, and `claude_agent_sdk/pr_review_crew/pr_review_crew.ipynb`. The patch applies to a small sample shop service and introduces a bug that its own tests fail to catch. Three prompts accompany it: `prompts/find.md`, `prove.md` and `patch.md`. The approximate runtime is 10 minutes, and the shared data is the `pr_review/` directory.